**Q: With the Subframe plugin for Claude, I assume I get one design back and can only change it by typing more prompts. Right?**

No, the workflow that Subframe describes is broader on both counts. You start with inspiration from real apps and landing pages, and then you compare variations of a design side by side on the design canvas, which is shown in the chat. Editing isn't limited to prompts either. All designs open fullscreen for review and for visual editing, and that fullscreen view works on desktop and on phones, so you can review or adjust a Subframe design from either kind of device.